Location decides whether replacing the message list in Ruby's tool runner takes over the conversation. The tool runner is the beta Claude SDK helper that runs tools and manages conversation state for you. Code that steps it with `next_message` and changes messages between steps has not taken over the history. The takeover occurs only if `runner.params[:messages]` is given a new value, or `feed_messages` is called, from within an `each_message` or `each_streaming` block.